Ingrid runs a small architecture studio and has hired a contractor to sync her project checklist with Zoom's to-do items. The contractor planned to request the admin version of every permission, then could not find one for creating new items.

The granular OAuth scopes reference in the partner-built Zoom plugin for Claude (anthropics/knowledge-work-plugins) explains the gap. It maps Zoom API endpoints to their permission strings, and its Tasks table reads:

| Endpoint | Scopes |
|---|---|
| Update task fields | `tasks:update:task`, `tasks:update:task:admin` |
| Delete a task | `tasks:delete:task:admin`, `tasks:delete:task` |
| Create a new task | `tasks:write:task` |
| Get task details | `tasks:read:task`, `tasks:read:task:admin` |
| List tasks | `tasks:read:list_tasks:admin`, `tasks:read:list_tasks` |

Four of the five endpoints have an `:admin` variant. Creating a task lists only `tasks:write:task`, so the contractor requests that plain scope for the create step.